A market analyst named Oskar hopes to have an AI assistant on his firm's AWS setup look up competitors' prices online, then save its notes to files. He asks a colleague whether the built-in abilities can handle both parts.

They cannot handle the first part. Claude Managed Agents on Amazon Bedrock, a beta API, does not support the `web_fetch` and `web_search` tools. As a result, the agent toolset `agent_toolset_20260401` on Bedrock holds only six tools: `bash`, `read`, `write`, `edit`, `glob` and `grep`.

Saving notes fits within that set, since `write` and `edit` are present. The online lookup does not, because neither of the two web tools is available in the toolset on Bedrock, so Oskar plans his workflow around the six that are.